Mei-Ling supports the tooling for a bioinformatics lab. She pointed Claude Code at a model identifier with a made-up internal name, and two researchers on different Claude Code versions report different context sizes for it.

Both reports can be right. When Claude Code can't match a pinned model ID to a model it knows, v2.1.323 and later use a 1M context window by default. Before v2.1.323, Claude Code assumed 200K for such an ID.

What Mei-Ling does depends on the model behind the ID and on the version. On v2.1.323 or later, if that model accepts less than 1M, she has to set the real window rather than rely on the default. On earlier versions, if the model accepts 1M, she appends the `[1m]` suffix to the ID to get the larger window. She adds that suffix only when the underlying model supports 1M context.